**Q: Does my agent sit blocked while its dynamic workflow executes? And does the whole thing become a black box until it's finished?**

No on both counts. In Claude Managed Agents (beta), the server executes the workflow, the multi-agent program your agent wrote, in the background. That execution is called a workflow run. Meanwhile the agent that wrote it can carry on with other work or simply end its turn.

You have two views into what's happening. Events for the run come through on the session's event stream. Separately, each agent taking part in the run works in a session thread, and you can list those threads, read them, and stream them. Dynamic workflows need the `multiagent_20261001` type, which Amazon Bedrock doesn't support.